# How to install and run the Claude for M365 deployment plugin

Claude for M365 is the set of Claude add-ins for Excel, PowerPoint, Word and Outlook. An organization that reaches Claude through an LLM gateway, Amazon Bedrock, Google Cloud Vertex AI or Microsoft Foundry configures and deploys the add-in with a plugin named `claude-for-msft-365-install`. One guided flow provisions cloud resources (for Bedrock or Vertex AI direct), generates the add-in manifest and obtains admin consent.

**1. Add the marketplace.** The plugin is published in the financial services marketplace. Run this in your shell:

```bash
claude plugin marketplace add anthropics/financial-services
```

**2. Install the plugin.**

```bash
claude plugin install claude-for-msft-365-install@claude-for-financial-services
```

**3. Check the version before each deployment.** List your installed plugins and compare the version shown with the latest published version:

```bash
claude plugin list
```

If your copy is older, update it:

```bash
claude plugin update claude-for-msft-365-install@claude-for-financial-services
```

**4. Start the setup wizard.** This step happens inside Claude as a slash command, not in the shell:

```
/claude-for-msft-365-install:setup
```

The wizard follows the connection path that you chose. On the Bedrock and Vertex AI paths, Node.js is required to generate and validate the manifest. The wizard checks whether Node.js is present and prompts you to install it if it is missing.

When the wizard finishes, the add-in is ready for tenant-wide deployment. Repeat step 3 the next time you deploy, because the version check applies to every deployment and not only to the first.